**Background sessions and scheduled wakeups (`/loop`)**

Background sessions waiting on a scheduled wakeup from `/loop` were handled differently from Claude Code 2.1.290 (October 5, 2026). They were left running through updates and low memory, because being restarted or shut down could silently lose the wakeup. Background sessions whose scheduled task was gone began moving to Completed about 20 seconds later, and they can be updated or shut down when idle.